Support for a particular effort level or thinking type is reported flag by flag in the example response of the Claude API's beta Get a Model endpoint (`GET /v1/models/{model_id}`). Four thinking types, `enabled`, `disabled`, `adaptive` and `between_tools`, each carry a `supported` boolean under `capabilities.thinking.types`. Five effort levels, `max`, `xhigh`, `high`, `medium` and `low`, each carry one too. Those five sit beside a top-level `supported` flag for effort as a whole, inside `capabilities.effort`.